A lender has asked an asset manager how full an apartment property will be over the next three months, and has said that he does not want hopeful leasing assumptions in the number. The deal is already in Radix with a recent rent roll.

The `occupancy-forecast` skill in the Radix Underwriting plugin for Claude suits that request. It builds a forward 30/60/90-day occupancy view for a Radix deal, starting from the deal's latest rent roll. It uses only committed changes, such as signed future leases, which count as scheduled move-ins, and notices to vacate, which count as confirmed move-outs.

That restriction is what the lender is after, since a prospect who has not signed a lease is not a committed change. The asset manager asks Claude for the forecast on the deal and reports the view at 30, 60 and 90 days.